Fetching a Plugin's newest version through the Plugins API (Claude Enterprise organizations only) does not require knowing that version's ID: the word `latest` goes in the last path segment.

```
GET /v1/organizations/plugins/plugin_01JyHfbRkZvD1gW7oTqXc3Ne/versions/latest
```

For a specific version, an ID starting with `pluginver_` goes in that position instead. That segment is the `version` path parameter of Get Plugin Version. The earlier segment, an ID starting with `plugin_` that identifies the Plugin itself, is the `plugin_id` path parameter.